A week before launching his language-learning app and its companion website, Devon has finished the code but none of the documents that he planned to link in the footer. He also wants visitors to see a notice where they can agree to cookies.

The iubenda plugin for Claude, listed in the Claude marketplace as "iubenda: Privacy policy & cookie banner", covers both parts of his list. With it, a user can generate three documents for a website or an app: a privacy policy, a cookie policy, and terms and conditions. The user can then set up a cookie banner, which collects cookie consent from visitors. Devon asks Claude for the three documents first and moves on to the banner afterward, following the order in which iubenda's listing presents the steps.